`/mcp` is the Claude Code command that plugin developers use to discover the names of Model Context Protocol (MCP) tools. According to the tool-usage reference in the plugin-dev toolkit's mcp-integration skill, its output covers four things: all available MCP servers, the tools each server provides, the tool schemas and descriptions, and the full tool names for use in configuration.

```bash
/mcp
```